Computer use on the Claude API, where Claude controls a desktop through screenshots, mouse and keyboard, comes with display size advice that depends on the work:

- General desktop tasks: 1024x768 or 1280x720.
- Web applications: 1280x800 or 1366x768.

Resolutions above 1920x1080 should be avoided, since they can bring performance issues. An application that does run at a higher resolution has to make sure that the coordinates Claude returns are accurately scaled to the screen.